John Kennedy, formerly founder and CEO of Mesa (acquired by Panorama in 2023), explained in Anthropic's case study why security was critical when the K-12 company Panorama selected Claude. In his words, "Standard AI tools that improve by learning from user interactions simply cannot be used with sensitive student data due to privacy concerns."